A risk manager at a payments company is asked whether it matters that developers merge AI-written changes with only a quick glance. The code usually works, and the engineers point to how much faster they deliver.

Anthropic's customer story on Qodo, a company that uses Claude to review and test code, describes this as a paradox. The tools meant to speed up code generation have the potential to introduce quality risks that could cost enterprises millions if the code is not properly reviewed. The story singles out high-risk environments such as payment systems and large-scale customer platforms, where a single unreviewed bug could cascade into massive financial losses or security breaches. It presents the challenge as one faced by everyone from solo developers to Fortune 500 companies, going deeper than productivity metrics.